On the support desk for a scheduling app that runs inside Zoom, Marcus sees two tickets with the same status code, 401, but different messages. He needs to tell the engineers which problem each user hit. The app's backend follows the in-client OAuth example from the partner-built Zoom plugin in anthropics/knowledge-work-plugins.

In that example, the `ensureAuthorized` middleware, a check that runs before a request reaches its handler, has two failure paths. When `req.session.tokens` is missing, the session holds no tokens and it returns HTTP 401 with `{ error: 'Not authorized' }`. When tokens exist but are near expiry and the renewal helper `refreshTokens(req)` throws, it returns HTTP 401 with `{ error: 'Token refresh failed' }`.

```javascript
if (!req.session.tokens) {
  return res.status(401).json({ error: 'Not authorized' });
}

if (req.session.tokens.expires_at < Date.now() + 300000) {
  try {
    await refreshTokens(req);
  } catch (error) {
    return res.status(401).json({ error: 'Token refresh failed' });
  }
}
```

Because the status is identical, Marcus sorts the tickets by the `error` text.